When one dynamic workflow run is over in Claude Managed Agents (beta), the client forgets its ID, reports the result and stays on the stream. In TypeScript that is `openRuns.delete` on the set of open IDs, a log line with `workflow_run_id` and `result.type`, and an unlabeled `break` that leaves only the `switch`. All of it lives under `workflow_run.status_ended`:

```typescript
case "workflow_run.status_ended":
  openRuns.delete(event.workflow_run_id);
  console.log(`Run ${event.workflow_run_id} ended: ${event.result.type}`);
  break;
```

Python's counterpart calls `open_runs.discard(...)`, prints those two values and likewise continues reading.